**Q: I got a new laptop and can't find the download for the Claude Science desktop app anywhere. Did they move it? I have months of analysis in there.**

The download wasn't moved. The standalone Claude Science desktop app has closed and is no longer offered for download, because Claude Science is now part of Claude. Access to the standalone app ended on December 16, 2026, or on January 8, 2027 for Enterprise.

Your months of analysis aren't lost on account of the closure, since saved work isn't deleted when access ends. You can add it to Claude at claude.ai/move-claude-science, and the Claude Science migration FAQ covers moving your work.